**Disabling, removing and updating community legal skills**

To switch off a community skill while keeping its files, a Claude for Legal user runs the first command below; to uninstall one that was installed via the hub, the second. The skill-manager skill backs both.

```
/legal-builder-hub:disable
/legal-builder-hub:uninstall
```

Updates are watched in two ways. Installed community skills are checked with `/legal-builder-hub:auto-updater`, and watched registries get a periodic check from the scheduled registry-sync agent. All of this belongs to Anthropic's `legal-builder-hub` plugin.